The controller of a distribution business has a forecast that shows a profit, and the owner asks how much money the day-to-day business actually brings in.

The answer is cash from operations (CFO). The formula reference of the 3-statement-model skill in Anthropic's anthropics/financial-services repository builds it like this:

```
CASH FROM OPERATIONS (CFO)
  Net Income (LINK: IS)
  + D&A (LINK: DA schedule)
  + Stock-Based Compensation (SBC) (LINK: IS or Assumptions)
  - ΔDTA (Deferred Tax Asset) (LINK: NOL schedule; increase in DTA = use of cash)
  - ΔAR (LINK: WC)
  - ΔInventory (LINK: WC)
  + ΔAP (LINK: WC)
  = CFO
```

Net Income comes from the income statement (IS). Depreciation and amortization and SBC are added. The change in the deferred tax asset, from the net operating loss (NOL) schedule, is subtracted, so an increase counts as a use of cash. Changes in accounts receivable (AR) and inventory are subtracted and the change in accounts payable (AP) is added, all three from the working capital schedule (WC).